Anthropic's bio-research plugin contains a troubleshooting guide for scvi-tools that names four places to turn for help. It lists them in this order:

1. Documentation: https://docs.scvi-tools.org/
2. GitHub issues: https://github.com/scverse/scvi-tools/issues
3. Discourse forum: https://discourse.scverse.org/
4. Tutorials: https://docs.scvi-tools.org/en/stable/tutorials/index.html

Two of the four, the documentation and the tutorials, are hosted on docs.scvi-tools.org.